`The token '&&' is not a valid statement separator` shows up during a Claude Code install on Windows when the CMD installer command has been run inside PowerShell. That CMD command, `curl -fsSL https://claude.ai/install.cmd -o install.cmd && install.cmd && del install.cmd`, chains its steps with `&&` and was copied for the wrong shell. The fix is to run the PowerShell installer in its place:

```powershell
irm https://claude.ai/install.ps1 | iex
```